Age and group status are collected early in a termination review because both bear on the release: older-worker protections impose release requirements, and group-termination release rules turn on whether others are being let go in the same decisional unit or program. Alongside those two items, the intake covers who the employee is by name or role, where they work, how long they have been employed, the planned date, and whether the reason is performance, misconduct, a reduction in force (RIF) or position elimination. This intake is Step 1 of termination-review, a skill in Anthropic's employment-legal plugin.